A hiking-route advisor is about to launch on Claude Opus 4.8, and one row of the release checklist is still empty: "evidence of safety testing on the underlying model." So far the developer has only pasted in a few of his own trial conversations, which show how his app behaved but say nothing about the model's formal evaluation.

The document he needs is the Claude Opus 4.8 system card, the write-up that contains the safety evaluations for that model. He can open it directly:

```
https://www.anthropic.com/claude-opus-4-8-system-card
```

The card is specific to Claude Opus 4.8, whose Claude API ID is `claude-opus-4-8`, so it matches what the advisor actually calls. He can read the evaluations there and put the link in the empty checklist row.